`SDKTaskProgressMessage` is the message that the Claude Agent SDK for TypeScript emits periodically while a subagent or background task is running. Its `type` is `"system"` and its `subtype` is `"task_progress"`. Every message has `task_id`, `description` and a `usage` object. The `run_id` field, which identifies one run of the task, is optional and requires Agent SDK v0.3.292 or later.

```typescript
type SDKTaskProgressMessage = {
  type: "system";
  subtype: "task_progress";
  task_id: string;
  run_id?: string;
  tool_use_id?: string;
  description: string;
  subagent_type?: string;
  usage: {
    total_tokens: number;
    tool_uses: number;
    duration_ms: number;
  };
  last_tool_name?: string;
  summary?: string;
  uuid: UUID;
  session_id: string;
};
```